**The six steps of a RAG pipeline for Claude**

A retrieval-augmented generation (RAG) pipeline finds the part of a document that is relevant to a question and passes it to Claude. It has six steps:

1. Chunk the source text into manageable pieces.
2. Generate an embedding, a list of numbers representing the text, for each chunk.
3. Store the embeddings in a vector database.
4. Embed the user's query.
5. Find the stored embeddings most similar to the query embedding.
6. Build a final prompt that combines the question with the retrieved chunk.